**Can my bootstrap server rotate its API key by returning a new `bootstrapHeaders` value in its response to Claude Desktop?**

No. Claude Desktop takes `bootstrapHeaders` and `bootstrapHeadersHelper`, the keys that supply request headers for the configuration fetch, from device management or the local configuration file only. It never reads them from the bootstrap response. Change the value in one of those two places, or point `bootstrapHeadersHelper` at an executable that fetches a short-lived token from your secrets manager.

Two related details apply to this request-headers mode. Header values are masked in the diagnostic report. Origin pinning also applies here exactly as it does in device-code mode, so choosing headers doesn't exempt you from it.